**Pull request feedback: one image, federation variables, and an extra line**

The pull request moves a Python service to Workload Identity Federation, which exchanges an identity-provider JWT for a short-lived Claude API token. The client takes no arguments, so the Anthropic Python SDK resolves credentials from the environment.

```python
from anthropic import Anthropic

client = Anthropic()
```

```
ANTHROPIC_API_KEY=<existing key>
ANTHROPIC_FEDERATION_RULE_ID=fdrl_...
ANTHROPIC_ORGANIZATION_ID=00000000-0000-0000-0000-000000000000
ANTHROPIC_SERVICE_ACCOUNT_ID=svac_...
ANTHROPIC_WORKSPACE_ID=wrkspc_...
ANTHROPIC_IDENTITY_TOKEN_FILE=/var/run/secrets/anthropic.com/token
```

**Comment 1: the description says "now federated", which is not yet true.** The SDK checks five tiers and stops at the first that yields a credential: constructor arguments, `ANTHROPIC_API_KEY` / `ANTHROPIC_AUTH_TOKEN`, an explicit `ANTHROPIC_PROFILE`, the federation environment variables, and the implicit active profile. The first line above is tier two and the other five are tier four, so the key overrides federation, and it does so silently.

**Comment 2: keep that line for this merge.** For a switch without downtime, the key remains while federation is configured in parallel and we confirm that the rule matches this service's token. Please reword the description instead.

**Comment 3: the follow-up has to reach beyond this file.** The key must be unset wherever the workload runs, which means the container environment, CI secrets and shell profiles. Run the CLI command `ant auth status` to see which source won, and attach its output.

**Comment 4: move the deletion task to the end.** The rollout plan deletes the key on merge day. Deleting it on the Claude Console's API keys page (`platform.claude.com/keys/api-keys`) comes last, after the service is running on the federated token.